A camera rental shop copied a coding agent's setup for a new job, reading today's lens prices from five known rival sites. No pages come back.

Two Claude Managed Agents settings govern this. First, a job that reads live web data needs both web tools enabled on its agent, as in this TypeScript `tools` entry for `client.beta.agents.create`:

```typescript
{
  type: "agent_toolset_20260401",
  default_config: { enabled: true, permission_policy: { type: "auto" } },
  configs: [
    { name: "web_fetch", enabled: true },
    { name: "web_search", enabled: true },
  ],
}
```

Second, the environment's networking mode applies to those tools. Under `limited` networking they reach only the hosts in `allowed_hosts`, and with none listed they return no page or search result. The shop should list its five rival sites there. A listed host is also open to the sandbox, not only to the two web tools.